A head of engineering has colleagues asking for two kinds of automation: some must react the instant work arrives, and others only need to run every morning. She wants to know what starting points to give them. Brandon Fuller, CTO of the legal document delivery company ABC Legal, spent a week building a starter kit for Claude Managed Agents with two templates, stored in dedicated git repositories, according to Anthropic's August 2026 customer story. The first template is for event-driven agents, which start the moment something happens, such as a new job arriving or a document coming back from a court. The second is for scheduled agents, which run on a timer: hourly, daily or weekly.